### What should I look at before going live on an EFS workspace?

*I'm the reviewer signing off on someone else's setup. What proves it's ready?*

Make two checks on the Enterprise Frontier Safeguards (EFS) workspace.

First, open the workspace's side panel on the Workspaces page of the Claude Console and find **Case review by**. Either of these values is correct:

- **My organization**
- **My organization (approved user profiles only)**

Second, confirm that the bucket change took effect before any real traffic is sent. Selecting the bucket during creation isn't the same as the change being live. Until it takes effect, Sealed Safety Data might go to Anthropic-managed storage instead of your bucket.

Test requests have their own condition on Claude Platform: send them only after Anthropic approves your first user profile.